A team that wants Claude to read PDFs with any model, through the Messages API as well as Managed Agents, and with no listed restriction on the type of document source, has three platforms to choose from. They are the Claude API, Claude Platform on AWS and Claude Models on Google Cloud (Anthropic managed). The qualifier on the last name matters: the Google managed variant offers PDF support through the Messages API alone, with base64 sources only.